**Q: Got `"input_transformations": []` back from Claude. Good or bad?**

Good. In the Claude Messages API, `input_transformations` reports the result of the preserved-thinking checks, which verify that replayed `thinking` blocks still match their conversation on models such as Claude Sonnet 5.5. It appears under the beta header `thinking-binding-controls-2026-08-01`. An empty array means that no thinking block was dropped and none failed the check.

When something did go wrong, the array holds one entry per affected block, and each entry has one of two types:

- `thinking_dropped`: the block was removed.
- `thinking_mismatch_allowed`: the block failed the prefix check but still reached the model unchanged.

An empty array differs from a missing field, which is what you get without the beta header.